**Q: When does the Claude Office add-in's manifest need the Entra single sign-on setting, and why would AWS care about a Microsoft identity?**

The setting is `entra_sso=1`. In the direct cloud setup run by the `claude-for-msft-365-install` plugin, it is needed for AWS Bedrock and for per-user config, meaning configuration delivered through a bootstrap endpoint or through extension attributes. The reason is the same in both cases: the Claude Office add-in acquires the user's Entra ID token and uses it to authenticate those flows. So even though Bedrock is an AWS service, the add-in's route to it depends on that Entra token. The keyless Azure AI Foundry path, which uses per-user Entra sign-in, also lists `entra_sso=1` among its manifest keys.